**Using your own AWS KMS key with a Workspace on Claude Platform on AWS**

An organization's own AWS KMS key qualifies for a Workspace on Claude Platform on AWS when it is single-Region and shares the Workspace's Region. The account matters too: a key held outside the Workspace's AWS account has one route to attachment, which is an update to a Workspace that is already active. The key is identified by its ARN, and that ARN is the value of `external_key_id`, the customer-managed encryption key (CMEK) parameter also found in the beta Create Workspace endpoint.